Leaving the choice of the next move to a lawyer is the point of the closing step in a subpoena triage run with Anthropic's claude-for-legal repository. Claude lays out a tree of next-step options tailored to the triage it has just completed, and the lawyer selects the branch to follow. The format of that tree comes from the `## Outputs` section in CLAUDE.md, the litigation-legal plugin's configuration file. The instruction to end this way belongs to the plugin's subpoena-triage skill.